Lena is a freelance web developer with no IT department. Late at night she is tempted to put Claude Code into bypass mode, one of its permission modes, and she regrets it the next morning. A sticky note on her monitor hasn't stopped her, and she assumes that a real lock is something only companies can deploy.

The Claude Code setting `disableBypassPermissionsMode` does what she wants. It is typically placed in managed settings, the administrator-deployed tier, where it enforces organizational policy. It works from any scope, though, so no administrator is required.

Lena can set `disableBypassPermissionsMode` in her own settings, for example her user settings file at `~/.claude/settings.json`, and lock herself out of bypass mode. An organization wanting the same result for all its developers would put that key in managed settings.